**Hi! First time parsing Claude's streamed events by hand. At what point do citations show up, and how do I know which text they belong to?**

They appear while the content block is still open, after its `content_block_start` event and before its `content_block_stop`. The Claude API sends each one as a `content_block_delta` event with a `citations_delta` payload, alongside the `text_delta` events that carry the words. The event's `index` names the block, so a citation and a piece of text with the same `index` belong together.

```sse
event: content_block_start
data: {"type": "content_block_start", "index": 0, ...}

event: content_block_delta
data: {"type": "content_block_delta", "index": 0, "delta": {"type": "text_delta", "text": "According to..."}}

event: content_block_delta
data: {"type": "content_block_delta", "index": 0, "delta": {"type": "citations_delta", "citation": {"type": "char_location", "cited_text": "...", "document_index": 0, ...}}}

event: content_block_stop
data: {"type": "content_block_stop", "index": 0}
```